**Briefing: three points for a team considering Claude**

This briefing summarizes what Anthropic's Claude product overview page says about cost, installation and connected tools.

**Cost.** Anthropic offers Claude plans for personal, team and enterprise use. Usage and cost vary from plan to plan. The overview page gives no prices in its answer on cost and sends readers to the Pricing page to choose a plan. Some features depend on the plan: Claude Tag, which lets people work with Claude directly in Slack, is available on Team and Enterprise plans.

**Installation.** Team members do not have to install the desktop app. Claude runs on the web and on mobile, for both iOS and Android. The Download page sets out all of the app options.

**Connected tools.** Claude links to many tools, databases and applications through connectors, and Anthropic's stated purpose for them is to let Claude do more relevant work. The overview page's sample tasks show Claude reading messages in Slack and Gmail, opening files in Google Drive and pulling numbers from Google BigQuery. Anthropic says "many" tools, not all of them, so a team should confirm each service it relies on. The Connectors page shows whether a given service is available.

**Next steps.** List the services that the team uses and look each one up on the Connectors page, then compare plans on the Pricing page.